During a disconnect from a Claude Desktop SSH remote session, a file call can fail for pointing outside the allowed folders, and an edit can fail for pointing outside the git worktree of a session that has its own. Calls within the allowed folders proceed, though read-only entries and the session's permission mode still apply. These outcomes come from the Claude Code engine checking paths against `allowedWorkspaceFolders` itself, which engines on Linux or macOS hosts can do when started by Claude Desktop 6.6395.0 or later.